Archive Tunnel Certificate does not block a request that targets a tunnel's last non-archived certificate; the Claude API's Tunnels API permits it. The consequence is that the tunnel rejects MCP (Model Context Protocol) traffic from then on, until a new certificate is added. The endpoint, `POST /v1/tunnels/{tunnel_id}/certificates/{certificate_id}/archive`, is in research preview and requires the `anthropic-beta: mcp-tunnels-2026-06-22` header.